**Design note: a customer-facing code maintenance agent on the Claude Agent SDK**

*Proposal.* We plan to offer our customers an agent that works through maintenance tasks in their repositories, built on Anthropic's Claude Agent SDK.

*Fit.* The product needs an agent that makes sense of a repository, changes it, and carries a long task through. The SDK supports autonomous agents that understand codebases, edit files, run commands, and execute complex workflows, which covers each of those needs.

*Governing terms.* Offering the agent to customers does not move us outside Anthropic's Commercial Terms of Service. Those terms govern use of the SDK, and they include the case where it powers products and services that we make available to our own customers and end users. The exception is narrow: it applies only to the extent a specific component or dependency is covered by a different license, and that component's LICENSE file is where the difference is indicated. We will read those files for the components we ship.

*Data Anthropic collects.* When we use the Claude Agent SDK, Anthropic collects feedback. This includes usage data such as code acceptance or rejections, associated conversation data, and anything users submit as feedback via the `/bug` command.

*Safeguards on that data.* Anthropic's protections include limited retention periods for sensitive information, restricted access to user session data, and clear policies against using feedback for model training. The full details are in two documents, the Commercial Terms of Service (https://www.anthropic.com/legal/commercial-terms) and the Privacy Policy (https://www.anthropic.com/legal/privacy).